An inventory system's maintainer needs to add a field to stored product records and bring in a new library, and she is unsure whether the change calls for a plan before anyone writes code. Harness Loop by Thinh Le, a plugin in the Claude plugin marketplace, sets out the test in its harness-tech-design skill, which is stage 2 of the Harness loop. The listing says to use it before implementing any change that adds or alters an interface, a data shape, stored state, a dependency, or behaviour across more than one area. Her change alters a data shape, touches stored state and adds a dependency, and any one of those triggers is enough. She therefore uses harness-tech-design before implementation, and stage 3, harness-write, then works from the settled technical design.